**Q: I've been estimating for twenty years and standard cost is what we've always quoted from. If Claude for Manufacturing only has standard cost, it treats that as just as good as actuals, correct?**

No, the quote-build skill ranks it lower and says so. When cost from closed work orders is not available, the skill does build the quote up from standard cost, but it attaches this exact label: "standard cost (3rd preference, no actual-cost comparable)". The skill's stated reason is that standard cost does not say whether the last job made money. You still get a cost buildup from the plugin in that situation, and the label records that no actual-cost comparable stood behind it.